**Q: One of my Claude Code subagents just stopped when a message got flagged. I expected it to carry on with another model. What decides that?**

Check the setting called "Switch models when a message is flagged". Claude Code 2.1.318 (November 4, 2026) changed how subagents behave when that setting is "Ask each time": they stop instead of switching models.

So with "Ask each time" selected, a stopped subagent after a flagged message is the intended result, and it does not continue on a different model. The change in that release applied to subagents and to that one value of the setting. If you remember a subagent switching models under "Ask each time", that was the behavior before 2.1.318.